**Q: Can a Claude Code cloud session call Anthropic's API host or read Claude's documentation sites without extra network setup? Which hosts exactly?**

Those hosts are on the default allowlist, the set of domains a cloud session can reach under **Limited** network access with **Allow package managers** checked, as in a new environment. The Anthropic entries are api.anthropic.com, docs.claude.com, platform.claude.com, code.claude.com, claude.ai, claude.com, support.claude.com, anthropic.com and www.anthropic.com. All nine are individual hostnames; none of them is a wildcard entry. If your organization has the unified HIPAA configuration applied, check that configuration's network access rules for the domains your sessions can reach.